**The Wix plugin for Claude: an overview**

The Claude marketplace carries a plugin listed under the title "Wix: AI website builder & custom domains". It serves two kinds of work. The first is making a website: a user can build an entire site and buy a domain without leaving the chat. According to the Wix listing, the user describes the site they want, including all the functionality they need, and a complete, business-ready site is generated in minutes.

The second kind of work is software development. For developers, the plugin is a way to build, manage and deploy Wix sites and apps with AI-assisted development. It provides 16 specialized skills, and together they cover the full Wix CLI development workflow. The listing names these areas among those covered:

- dashboard extensions
- backend APIs
- site widgets
- service plugins
- CMS data collections

Two kinds of Wix-specific knowledge accompany the skills. One is knowledge of the Wix Design System, abbreviated WDS, which is a component library. The plugin draws on it for building admin interfaces, and the listing describes its knowledge of the library as deep. The other is reference-driven API discovery for Wix SDKs.

The plugin therefore addresses both a person who wants a finished site and a domain from a conversation, and a developer who is adding features to an app built with the Wix CLI.